Four questions tell you whether to pause before linking a cloud account in the Verification Portal. Is the account used by another of your Anthropic organizations, for example the one behind Claude Models on Google Cloud (Anthropic managed) or Claude Platform on AWS? Does it have a data retention exemption or zero data retention (ZDR) already? Do your end customers get ZDR from you, in which case separating eligible traffic must be planned before any link? Is it an AWS GovCloud (US) account or its associated standard account? A yes to any of them means contacting your Anthropic account team first.